**Tickets, SQL, and static slides**

People who want an answer from company data typically file a ticket or write SQL, and an idea better shown in motion typically becomes a static slide, so they wait or skip it. That is Anthropic's account of the problem in its October 8, 2026 announcement. Its answer lets users ask Claude for the dashboard or animation itself and see how it was made: charts expose their queries, and animations are editable code. Claude produces a first version, while the choice of what to share stays with the user. The two products are Claude Dashboards and Claude Motion.